**Can someone show me what the folder for an Agent Skill looks like once it has more than one file?**

Here is the layout of a custom Skill named `pdf-processing`:

```text
pdf-processing/
  SKILL.md
  FORMS.md
  REFERENCE.md
  scripts/
    fill_form.py
```

`SKILL.md` contains the main instructions that Claude reads when the Skill is triggered. `FORMS.md` is a guide to filling in forms, and `REFERENCE.md` is a detailed API reference. The `scripts/` folder holds `fill_form.py`, a utility script that Claude executes using bash. Everything beyond `SKILL.md` is bundled material that Claude accesses only when referenced. This example is a custom Skill, distinct from Anthropic's pre-built `pdf` Skill.